Stubbed tools are the fallback in an eval of a Claude app. The preferred method measures real outcomes through the real entry point, the function, endpoint or script that produces the app's output. Stubs come in only when that can't run safely or reproducibly: the tools have real-world side effects like sending emails, writing to databases or deleting files, or they depend on live external state that has since changed. A stub can optionally replay canned tool results. Grading then targets the model's tool calls and response text in place of the downstream effect.